Before a Monday team meeting, a sales manager at a catering company wants to know where each pending deal stands. She is drafting the agenda in a chat with Claude and does not want to break off to open another application.

Her company's customer data is in Lightfield, a CRM (customer relationship management system) that has a plugin in the Claude marketplace. The listing for the Lightfield plugin says that users can look up records, filter by any field, track deals through their pipeline and manage their workspace without leaving the conversation. A pipeline here means the stages that a deal passes through. With the plugin added to Claude, she can ask in plain language to look up a particular account, narrow the results by a field that matters to her, and check how her deals are moving, all in the same chat as the agenda.